A user of Claude Desktop on third-party (3P) who finds no way to add a design system (a set of brand and style templates for designs and slides), update or remove one, or choose another default may be in an organization that turned design systems off. In that state the app hides **Settings > Design systems**, and all four actions go with it. The configuration behind this is `artifactsDesignSystemsEnabled` with the value `false`, supported in Claude Desktop 19.9903.0 or later.